When a Windows Zoom Video SDK app needs to pass custom data to other participants, it has two calls: `sendCommandToAll(L"...")` for everyone and `sendCommand(user, L"...")` for one user. The receiving side overrides `onCommandReceived(IZoomVideoSDKUser* sender, const zchar_t* cmd)` in its delegate, the class that handles SDK events. The Zoom plugin's SDK Architecture Pattern guide, in Anthropic's knowledge-work-plugins repository, calls this feature the command channel, and its singleton, fetched with `sdk->getCmdChannel()`, is `IZoomVideoSDKCmdChannel`.

```cpp
sdk->getCmdChannel()->sendCommandToAll(L"custom-data");
sdk->getCmdChannel()->sendCommand(user, L"private-data");
```